During an incident review, a reliability engineer wants the raw numbers for the last hour from two different backends, preferably in a single request to Grafana.

`POST /api/ds/query` does that, according to the grafana-api skill reference in Anthropic's claude-tag-plugins repository. The body sets `from` and `to` as millisecond epoch values (string or int), and relative values like `now-1h` also work. Each entry in `queries` carries a `refId` label, a `datasource` with its `uid`, `intervalMs`, `maxDataPoints` and fields specific to that datasource type.

```
{
  "from": "now-1h",
  "to": "now",
  "queries": [
    { "refId": "A", "datasource": {"uid": "<uid>"}, "intervalMs": 30000, "maxDataPoints": 500,
      ... per-datasource fields ... }
  ]
}
```

Multiple queries with different `refId`s run in one call, so she adds a second entry with its own `refId` and the other backend's `uid`.